**Order of operations for fixing restricted Claude API calls?** I maintain agent tooling on Claude Managed Agents (beta). Several Claude API calls made by code in our `limited` cloud sandbox come back with sandbox-restriction errors. My plan: widen the host allowlist first, open up networking if that fails, refactor last.

**Answer:** Skip straight to the refactor. The remedy is to move those calls out of the sandbox. Step one of your plan has no effect, because the Claude API itself produces these 400 and 403 errors, and extra entries in `allowed_hosts` don't change its response. Step two is the one to avoid: under `unrestricted` networking, anything in the sandbox can leave it. One case has a lighter alternative, since a Messages API request refused for redeeming a fallback credit can also be retried without the credit.